# Exercise: predict the stored profile after a rebrand

Your customer Harbor Maps has become Tideline. On Claude Platform, that customer has a user profile, the per-customer record that your organization created in the Claude API, and it needs the new name.

**Setup.** Two things must be at hand: the `uprof_` ID saved at creation time, and credentials for the organization that created the profile. Use the same credentials that created it.

**Stored values before the call (excerpt):**

```json
{
  "name": "Harbor Maps",
  "metadata": {"plan": "starter", "region_team": "west", "trial_cohort": "q3"}
}
```

**Body sent to `POST /v1/user_profiles/{id}`:**

```json
{
  "name": "Tideline",
  "metadata": {"plan": "growth", "trial_cohort": ""}
}
```

Write down what you expect before reading on.

**Result (excerpt):**

```json
{
  "name": "Tideline",
  "metadata": {"plan": "growth", "region_team": "west"}
}
```

**Explanation.** The endpoint performs a partial update, so only what the body names can change.

- `name` was swapped for the new value. `access_type` follows the same replace rule, but it was absent from the body and kept its value.
- `metadata` was merged one key at a time. `plan` was overwritten, `trial_cohort` was deleted because its value was an empty string, and `region_team` survived because it wasn't mentioned.
- `external_user_details` was untouched. Had the body included fields from it, each of those fields would have replaced its stored counterpart.

**Follow-up question.** Could the same request also wipe a value in `external_user_details`? It could not. Those values can't be cleared, and the API answers `null` there with a `400`.

The same endpoint serves account status changes, for example when you suspend a customer's account.